**Auto mode keeps blocking normal internal work. Can I teach it what we trust?**

*Love auto mode in Claude Code, but it keeps stopping routine stuff against our own repos and storage buckets. Any way to tell it those are ours?*

Use the `autoMode` setting. In auto mode a classifier decides what gets blocked and what is allowed, and `autoMode` lets you add rules of your own to that decision. Its intended use is exactly your case: describing the repos, buckets and domains your organization trusts, so the classifier stops blocking routine internal operations.

The key goes in user or managed settings and takes rules written in prose. Put the literal string `"$defaults"` in each array you set, or your rules can replace the classifier's built-in ones.